**Questions and answers: the Elicit plugin for life sciences teams**

*Which field is the Elicit server designed for?*
Life sciences research and development. Elicit's listing on the Claude marketplace describes the server as "Built for life sciences R&D workflows."

*How much literature does it reach?*
More than 125 million academic papers, by the listing's count. The listing calls this collection a corpus.

*What does the listing say agents can do with it?*
It names three activities: surveying evidence rapidly, comparing findings from one study to another, and surfacing key data points. The listing's claim is that agents can do these things without manual literature review.

*Which stages of research is it said to accelerate?*
The listing gives a span with two endpoints, saying that the server accelerates everything from target discovery to systematic evidence assessment.

*How many tools does Elicit provide, and what are they called?*
There are five:

1. `search_papers`
2. `search_trials`
3. `create_report`
4. `list_reports`
5. `get_report`

*How do the tool names divide?*
Two begin with "search," one for papers and one for trials by name. The other three refer to reports, with the verbs create, list and get.

*Whose figures and claims are these?*
The corpus size of over 125 million papers and the statements about faster evidence work both come from the Elicit listing on the Claude marketplace.